Parallel tool use needs no opt-in on the Claude API. The name refers to Claude calling more than one tool within a single response, and on supported models such as `claude-opus-5-6` this may happen by default. An application should therefore be ready to receive several tool calls at once and to return a result for each. Developers who need to avoid this behavior can disable parallel tool use.